**Pauses before consequential steps in the corporate-legal plugin**

The cold-start-interview skill, which sets up Anthropic's corporate-legal plugin (anthropics/claude-for-legal), has Claude tell non-lawyer users that it will pause before steps with legal consequences. The listed steps are signing a contract, terminating someone, sending a demand, filing something, clearing a launch and responding to a regulator. At such a point Claude will ask whether the user has reviewed the matter with an attorney, and it will put together a short brief so that the conversation with the attorney is fast.